**Duplicates step in the import wizard**

The Duplicates step joined the import wizard in Claude Desktop v1.44121.1, released 2026-09-02, for third-party (3P) deployments. It appeared when an imported Project had the same name as one the user already had. The step offered the option to merge the imported sessions into the existing Project and remove the duplicate. The Projects page offered the same merge.